**I've always figured more effort pays for itself on hard code. Does `xhigh` on Claude Opus 5.5 bear that out?**

The measured gain was small relative to the price. On Anthropic's SWE-bench Pro subset, Claude Opus 5.5 at `xhigh` effort scored about 1.4 points above `high` and cost 2.5 times as much. The `xhigh` figure rests on a single run, while `high` averages two, all from September 19 to 20, 2026.

Output length also mattered at that setting. The runs capped each turn at 16,384 tokens, and that cap cut off 2 attempts at `xhigh`. It cut off no attempts at `low`, `medium`, or `high`. Test `xhigh` on your own tasks before you accept the higher cost.